`provider_config`, the KMS provider identity and auth coordinates of an `anthropic_external_key` resource in the Anthropic Terraform provider, can be changed only while no workspace, active or archived, has the key as its `external_key_id`. Once one does, the Terraform plan still shows an update, but the API refuses it and the apply fails. Two special cases apply. A Google Cloud key's provider and `key_name` can never be changed. On Claude Platform on AWS (`platform = "aws"`), a change replaces the key instead.